**Where do the Helm charts for self-hosted Claude Managed Agents come from, and which folder should my shell be in when I run the install?**

The two charts are in the release archive. To request access to the download, contact your Anthropic account team. If you belong to a Claude Console organization that already has access, sign in to the Claude Console at https://platform.claude.com and switch to that organization.

Once you've downloaded the archive, extract it and run every Kubernetes install command from its top directory. The commands use relative paths such as `kubernetes/server/Dockerfile`, `kubernetes/sandbox`, and `kubernetes/server/chart`. Note the archive's name too: the version after the `v` is the tag that your images need.